**Two engineers at a whiteboard: chunking, waiting time and launch on the Claude API**

**Priya:** Litigation sent forty related exhibits and wants one overview. Together they surpass Claude's context window. Can a better prompt fix that?

**Tomas:** This calls for something beyond standard prompt engineering. The advanced strategy for it is meta-summarization. We break the text into smaller chunks, get a separate summary of each, and then Claude combines those into a summary of the whole.

**Priya:** Do we need that for every matter?

**Tomas:** It's essential in two cases: a document too large for the context window, and several related documents summarized together. Your exhibits fall under the second. When a whole document fits, it's optional, although it often picks up important details that a single summary missed.

**Priya:** More requests per matter means more waiting.

**Tomas:** It can. A long, token-heavy document might take Claude up to a minute to summarize. With a big collection we send API calls in parallel so the batch ends in a reasonable time.

**Priya:** All at once?

**Tomas:** No. Anthropic's rate limits determine the most calls we can have running in parallel, so we check them before picking a number.

**Priya:** Is parallelism the only launch item?

**Tomas:** It's one of three. The second is guarding against legal liability from errors in the summaries. The third is handling each document format we expect as input. Ask litigation what file types those exhibits come in, and I'll draft the question for counsel.